**"Anything on AWS gets a prefix" is the wrong rule**

In a veterinary appointment bot, a helper function adds `anthropic.` to the model name whenever the deployment target mentions AWS. The developer is about to add Claude Platform on AWS as a target and wonders whether the shortcut still produces the right name for Claude Sonnet 5.

It would not. The prefix belongs to Amazon Bedrock, not to AWS in general, and the two Bedrock platforms differ from each other:

| Platform | Model ID |
| :--- | :--- |
| Amazon Bedrock | `anthropic.claude-sonnet-5` |
| Amazon Bedrock (bedrock-runtime) | `global.anthropic.claude-sonnet-5` |
| Claude Platform on AWS | `claude-sonnet-5` |

The plain `claude-sonnet-5` is also the ID on the Claude API, Microsoft Foundry, and both the Google managed and Anthropic managed versions of Claude Models on Google Cloud. An explicit lookup by platform should replace the string-matching helper.